**Q: One of our Claude Code plugins installs by running a command from its marketplace entry. How can a script tell whether that command failed or just wrote some warnings?**

That kind of plugin has a `command` source, and the `claude plugin install --json` result has two fields describing how the command ran. `commandFailed` is `true` when the command exited with an error, was killed by a signal, or timed out. `commandPrinted` is `true` when the install succeeded and the command wrote to stderr, so it marks a working install with output you may want to read.

Both fields require Claude Code v2.1.330 or later, so a script that may run on older versions shouldn't depend on them.